"Print-like typography" and "institutional publishing elements" are examples of descriptive design phrases that can go in a prompt to Claude. In a company newsletter request, wording like this helps inspire Claude to design and format the information in a way that mimics digital publications and online news sites. Claude Academy notes that when such descriptions are missing, Claude may default to more basic formatting.